**Q: I came across something called Trellis while browsing Claude's plugins. What is it, and who is it meant for?**

Trellis is a plugin listed in the Claude marketplace on claude.com. Its full name is "Trellis - Claude for Trial Court Litigators", and that name identifies its audience: lawyers who litigate in trial courts. The listing says that the plugin connects Claude to U.S. state trial court data, such as dockets, rulings, verdicts and filings, so that a litigator can use Claude for work like legal research and motion drafting. The marketplace page carries an "Add to Claude" link and a list of the plugin's tools.